Hana's review agent ends its work with a paragraph of prose, and her script searches that paragraph for words like "approve" or "deny". Phrases such as "I would not approve this" fool the search.

Terminal tools solve this for agents on the Claude API. A terminal tool is a tool whose call records the final decision and ends the run. In the Claude Cookbook's Cost Optimization example, the system prompt tells Claude to conclude every adjudication by calling exactly one of `approve_claim`, `deny_claim`, `route_to_supervisor` or `refer_to_siu`. The agent loop watches a Python dict that maps those names to verdict labels:

```python
TERMINAL = {
    "approve_claim": "APPROVE",
    "deny_claim": "DENY",
    "route_to_supervisor": "SUPERVISOR",
    "refer_to_siu": "FRAUD",
}
```

Hana can define one tool per outcome, add the same "exactly one" instruction, and read the verdict from the name of the tool that was called.